**`claude --debug` for checking an Elicitation hook**

`claude --debug` starts Claude Code with a debug log that can confirm an Elicitation hook is answering an MCP server's request for user input. After starting it, give Claude a task that makes the server ask its question, such as a request for a project key. If the hook works, no dialog appears, and the debug log has a line that contains `Elicitation resolved by hook:` and `accept`.

```bash
claude --debug
```